# Briefing: what read access to Terraform state reveals with the Anthropic provider

When someone asks for read access to the state of a configuration built on the Anthropic Terraform provider (currently in beta), the answer depends on what that state contains. State is the record in which Terraform keeps the values it manages, and it stores what you configure as plain text. The exception is a write-only argument, whose value goes to the API without being saved.

**If the configuration manages organization resources,** a reader sees how workspaces and service accounts are laid out, the federation issuers and rules, the identifiers of encryption keys, and the endpoint URLs and header names of OpenTelemetry destinations. None of these are secrets. Members' names, emails and roles appear too, but only when the configuration uses the `anthropic_organization_user` or `anthropic_organization_users` data source. Taken together, this state shows which people and which service accounts can act in the organization.

**If the configuration manages Managed Agents resources,** the reader gets the agents' system prompts, their custom tool schemas, memory content, and every skill file whose text was written inline through the `content` argument.

**What the reader won't find** are vault credential secrets and the GitHub repository token of a deployment. Both are write-only arguments, so state never holds them.

**Who else sees the same values:** plan output repeats what is configured. A pipeline that posts plans as pull-request comments, or prints them to CI logs, shows those values to everyone who can open the comment or the log, unless a value is marked as sensitive. That marking affects plan output only, so a person with state access still reads the value.